**Which path and address go in which runner variable**

A Claude Code self-hosted runner started by systemd has to know where the Agent Proxy listens and which certificate files to use. In the example unit for Debian or Ubuntu on x86-64, `/etc/ssl/agent-proxy-cas.pem` goes in `NODE_EXTRA_CA_CERTS`, and `/etc/ssl/certs/ca-certificates.crt` goes in both `REQUESTS_CA_BUNDLE` and `SSL_CERT_FILE`. The proxy, self-hosted and in public beta, is reached at `https://<proxy-host>:8443`, the value that `claude-runner.service` assigns on this line:

```ini
Environment=SELF_HOSTED_RUNNER_AGENT_PROXY_URL=https://<proxy-host>:8443
```